The `oss-review` skill, the open source license check in Anthropic's `ip-legal` plugin (claude-for-legal repository), tells Claude to establish the deployment model before it classifies any obligations. The deployment model is how the code will be delivered, and the skill lists four options: SaaS, distributed binary, internal only, or embedded. Its stated reason is that the same dependency list triggers different license obligations depending on which of these applies.